**Separating a finished turn from one ended by errors in Managed Agents**

A turn that finishes on its own and a turn cut short by errors both leave a Managed Agents session (Claude API, beta) idle, so the `session.status_idle` event type alone does not separate them. When errors kept recurring until the retry budget was spent, or when an error escalated to `retry_status: 'exhausted'`, the event's stop reason is `retries_exhausted`. When the agent reached the natural end of its turn and can accept another user message, the stop reason is `end_turn`. Both values appear in `stop_reason.type`.